A freelance developer has just installed a tool for handling in-app purchases on a client project. She wants a map of what it can do before she starts typing requests at random.

The RevenueCat plugin for Claude Code has two sets of tools. It includes four slash commands:

```
/rc:status
/rc:create-app
/rc:create-product
/rc:apikey
```

These cover a project overview, app setup, product creation and SDK key retrieval. For more involved tasks, it has three specialized agents: Project Bootstrap, which automates full project setup from scratch; Troubleshooting, which diagnoses subscription and purchase issues; and Paywall Builder, which creates styled paywalls. She can use a command for a single defined step and turn to an agent when the job is larger.